**Skills in Claude Managed Agents**

Skills are reusable, filesystem-based resources that provide an agent in Claude Managed Agents (beta) with domain-specific expertise. That expertise takes the form of workflows, context and best practices, and it turns a general-purpose agent into a specialist. The agent uses a skill automatically when the skill is relevant to the task at hand.